# Design note: registering an internal token issuer for Workload Identity Federation

**Context.** A team runs an OIDC provider whose JWTs carry `iss` set to `https://idp.internal:8443`. The team wants Workload Identity Federation (WIF), which exchanges those JWTs for short-lived Anthropic access tokens, and must register the provider as a federation issuer.

**The URL problem.** Any `issuer_url`, `jwks.discovery_base` or `jwks.url` that Anthropic connects to must be `https` on port `443`, with a public DNS hostname resolving to public IP addresses and no IP literal. Violations come back as `400 invalid_request_error` with the offending field's name at the front of the message. The internal address fails on both host and port.

**Decision.** Use the `inline` JSON Web Key Set (JWKS) mode. In `inline` and `explicit_url` modes, and in `discovery` mode once `jwks.discovery_base` is set, Anthropic never fetches `issuer_url`. The value serves only as a string to compare with `iss`, so an internal hostname and a non-standard port are allowed. With `inline`, the team updates the issuer whenever its keys rotate.

**Signing.** The provider will sign with ES256. The accepted set is ES256, ES384, ES512, RS256, RS384, RS512, PS256, PS384 and PS512, while HMAC algorithms (`HS256`, `HS384`, `HS512`) and `none` are refused. Each header will carry a `kid` matching a JWKS key, because tokens lacking one are rejected.

**Replay.** The provider includes `jti`, and the issuer's `check_jti` field keeps its default of enabled. Each `jti` can then be exchanged once for this issuer, and a second attempt is rejected as a replay. Assertions without `jti` skip this check.

**Name.** The issuer is called `internal-idp`, which fits `^[a-z0-9-]+$` and the 1 to 255 character limit shared by issuer, rule and service account names.